For research on one company, a B2B seller's AI assistant can draw on Draup tools that carry the `accounts_` prefix. Three with financials in the name are `accounts_financials_forecast_v3`, `accounts_financials_revenue_by_region_post_v3` and `accounts_financials_revenue_rnd_timelines_v3`. Others include `accounts_customers_summary_v3`, `accounts_get_skills_architecture_v3`, `accounts_hiring_timeline_v3` and `accounts_talent_flow_workforce_trends_v3`. All of them appear in the tool list for Draup for Sales in the Claude marketplace.